Before approving a new internal chatbot, a platform engineer named Aisha has to list every third-party crate it pulls in directly. The developer says the project follows the Rust version of the Model Context Protocol (MCP) tutorial "Build an MCP client" (docs version 2026-07-28).

That tutorial depends on `rmcp` 3.4, the Rust MCP SDK, plus seven other crates:

```toml
anyhow = "1.0.104"
jsonschema = "0.59"
reqwest = { version = "0.13", features = ["json"] }
serde = { version = "1.0", features = ["derive"] }
serde_json = "1.0.151"
tokio = { version = "1.53", features = ["full"] }
dotenvy = "0.15.7"
```

Three entries enable a feature: `json` for `reqwest`, `derive` for `serde`, and `full` for `tokio`. The client uses `reqwest` to call the Anthropic Messages API directly, and `jsonschema` to validate structured tool results against the schema a tool declares. Aisha can compare this list against the project's `Cargo.toml`.